To show what each case cost and which outputs were cut off, an eval report for a Claude app depends on data recorded per case by the runner. A streaming proxy or wrapper serving as the app's entry point may never pass that data along. In that situation, propose a small, purely additive edit to the wrapper's final event so that it carries the missing fields: `model`, `usage` and `stop_reason`.